One record per line is an answer format that needs more than the single last value when Claude Sonnet 5.5 is asked for JSON in the prompt. Slicing between the outermost braces doesn't work either, since an occasional draft would be merged with the final answer. The rule, shown in Python, is to keep the last run of values separated by nothing but spaces, commas, or line breaks:

```python
import json

def last_json_run(text):
    decoder = json.JSONDecoder()
    run, end, i = [], 0, 0
    while i < len(text):
        if text[i] in "{[":
            try:
                value, stop = decoder.raw_decode(text, i)
            except json.JSONDecodeError:
                i += 1
                continue
            if run and text[end:i].strip(" ,\r\n"):
                run = []
            run.append(value)
            end = i = stop
        else:
            i += 1
    return run
```